Formula recalculation is the reason to install LibreOffice, and that install is optional. Running the bundled Python agent examples is the reason to have Python 3.9 or later. The two items always on the list are a runtime, Node.js 18 or later or else Bun, and an Anthropic API key from console.anthropic.com. Together these make up the prerequisites for the Excel Demo, the Electron desktop app in which Anthropic demonstrates spreadsheet work with the Claude Agent SDK for local development only.